Coaches using a youth-sports league app dictate rough notes after practice and want a tidy message to parents a moment later. The work is routine, but the message has to read well and the coach is waiting by the car. The developer wants neither a slow response nor a clumsy one.

Claude Sonnet 5.6 suits this. It is the Claude Platform model for everyday tasks and offers the best combination of speed and intelligence. The developer sends each note to the Messages API, which gives direct access to Claude models, with `claude-sonnet-5-6` as the model ID. Claude Sonnet 5.6 costs $2 per million input tokens and $10 per million output tokens. If a season's messages add up to 4 million input tokens and 1 million output tokens, the total at those rates is $8 plus $10, which is $18.